**Managed Agents additions in Anthropic PHP SDK 0.55.0 to 0.58.0**

Managed Agents support in the Anthropic PHP SDK grew across three October 2026 releases. Version 0.55.0 (2026-10-06) added `url_sources` to the `web_fetch` tool config. Version 0.57.0 (2026-10-09) added workflows, multiagent configuration and thread status filtering. Version 0.58.0 (2026-10-14) added `execution_identity` to agents.